**Specification: an internal `append_tool` helper for Claude Managed Agents sessions**

*Purpose.* Our application needs a function that adds one tool to an existing Claude Managed Agents session. The platform call is `sessions.update()`, written in Python as `client.beta.sessions.update(session.id, agent={...})`, with `tools` and `mcp_servers` nested inside `agent`. Every array passed there overwrites the current one, so the helper builds append behavior on top.

*Requirements.*

- **R1, status check.** The helper proceeds only when the session is `idle`, the status the update requires.
- **R2, no silent interrupts.** A `running` session must be interrupted before its tools or MCP servers can change. The helper leaves that decision to the caller, because with async tools `running` can mean the agent is just waiting for a call, and an interrupt ends that work.
- **R3, read before writing.** The helper issues a `GET` for the session, adds the new entry to the tools list it receives, and sends the whole list back with a `POST`. It never sends the new tool alone.
- **R4, preserve restrictions.** Existing entries go back intact, including the toolset's `default_config` and `configs` and the `permission_policy` of each custom tool. Losing them makes the policy revert to `always_allow` and brings the web tools back on.

*Out of scope.* The helper does not handle `model`, `system` or `skills`, since `tools` and `mcp_servers` are the only agent-configuration fields that can change after creation. It also ignores `title`, `metadata` and `budget`. Those belong to the session and have their own update paths.

*Acceptance test.* Starting from a session with web tools disabled, append a tool and confirm that they are still disabled.